"How many hours should I budget for the rollout?" A project coordinator at a university is planning next month's IT work. She has heard that the markings on documents uploaded to Claude can now be retrieved, and she assumes someone will have to flip a setting in Claude and book time with the Microsoft administrators.

Neither step is needed for the feature itself. The Compliance API's support for Microsoft Purview sensitivity labels, which Anthropic announced in beta on Dec 9, 2026 for eligible Claude Enterprise organizations, has nothing to turn on. There is also nothing to set up in Purview.

The reason Anthropic gives for the Purview side is where the labels come from: each uploaded file itself. A Word, Excel, PowerPoint, or PDF file that a member uploads to a chat or project brings its label along.